Files API retention on Claude Platform has two end points. A file held by the Files API, the service at `/v1/files` that stores uploads for reuse by `file_id`, persists until someone explicitly deletes it or until its configured expiration is reached. Either event is enough. This rule is the detail attached to the feature's zero data retention status, which is "Not eligible".